**What exactly do I paste into Zed's keymap.json if Claude Code's /terminal-setup couldn't add its binding?**

Add this block as an entry in the keymap array, which is the top-level array of Zed's `keymap.json`:

```json
{ "context": "Terminal", "bindings": { "shift-enter": ["terminal::SendText", "\u001b\r"] } }
```

The block applies in Zed's `Terminal` context and binds `shift-enter` to the `terminal::SendText` action with the text `\u001b\r`. Claude Code prints this same block whenever `/terminal-setup` leaves a Zed keymap unchanged, together with the path to the file, so you can also copy it straight out of that message.